The Gmail connector for Claude, listed in the Claude marketplace, includes three tools for finding and reading mail. Its tool list names them as follows:

```
search_threads
get_thread
get_message
```

Going by the names, `search_threads` is the search tool and works on threads, while `get_thread` and `get_message` retrieve a thread and a message respectively. The listing also says that Claude can search through a user's messages and read entire email threads.